**`bootstrap_url` and `gateway_auth_source=entra` in Claude for M365**

`bootstrap_url` and `gateway_auth_source=entra` are the preferred ways to handle credentials when the Claude for M365 add-ins (Claude for Excel, PowerPoint, Word, and Outlook) are deployed with third-party platforms such as Amazon Bedrock, Google Cloud Vertex AI, Microsoft Foundry, or an LLM gateway. The first key points the add-in to a bootstrap endpoint, a service that returns configuration values. The second makes the add-in send the user's own Microsoft Entra access token to a gateway that validates such tokens. With either one, no credential appears in the manifest or in any URL.